**Q: Our team is about to add Zoom meetings to our Android app and we keep arguing about what to build first. Does the Zoom plugin for Claude suggest an order?**

It does. The Meeting SDK Android Guide, in the partner-built Zoom plugin in the GitHub repository anthropics/knowledge-work-plugins, recommends five steps for integrating the Zoom Meeting SDK (software development kit) on Android:

1. Initialize and authenticate the SDK.
2. Get a first successful join in the default UI.
3. Add feature flags/settings and error handling.
4. Move to custom UI only for required UX control.
5. Add observability for meeting status and SDK callback failures.

In this sequence, a working join comes before feature flags, settings and error handling, and custom UI is conditional on needing control over the user experience (UX).